Before a Friday meeting, a recruiter named Joao needs to know which candidates have not yet heard back after their interviews. The answer is scattered across entries, notes and colleagues' remarks in his team's workspace.

That workspace is in Fibery, and with the Fibery plugin for Claude he can put the question as he would to a colleague. The plugin's marketplace listing offers almost his exact case: "Who's still waiting on interview feedback?" Its other examples are "Which customers asked for the features we shipped last month?" and "What happened with the Acme deal this week?" According to the listing, Claude answers by searching records, documents, comments and activity history in Fibery, which are the places where Joao's answer is spread out. The listing adds that Claude turns the answers worth keeping into live reports.